# Troubleshooting a statistics verification in Claude.ai

These entries apply when you ask Claude to recompute a published paper's statistics and record the work in an Excel workbook.

**You attached only the paper.**
Verification compares reported values with recalculated ones, so Claude needs the underlying raw or supplementary data as well as the manuscript. A typical set is the manuscript as a PDF plus data files in XLSX format. Add whichever part is missing.

**You can't find where to add the files.**
There are two routes. The (+) button in the chat bar lets you browse your files. You can also drag the manuscript and any data files and drop them into the chat box area.

**The workbook in the chat looks like a plain layout.**
What appears in the conversation is a preview, and it shows the workbook's structure. The working formulas, the conditional formatting that highlights issues, the dropdown filters for exploring results and the detailed calculation notes are in the real file. Download it and open it.

**The workbook is hard to navigate.**
Tell Claude how you want it organized. Claude can give each analysis its own sheet with step-by-step calculations and add a summary sheet that gathers the issues. Formatting can be requested in the same message:

```text
Build me a detailed Excel workbook of your verification. Create separate
sheets for each analysis showing your calculations step by step, plus a
summary sheet highlighting any issues. Use professional formatting, frozen
headers, filtered columns, and clear notes explaining what you found.
```